Plugging your own logging library into the Anthropic TypeScript SDK does not mean that it receives every message. A very verbose logger still gets only what the SDK chooses to send, and a stricter logger can discard some of what arrives. The SDK's side of that filtering is the `logLevel` client option, which accepts `'debug'`, `'info'`, `'warn'` (the default), `'error'` and `'off'`, and continues to apply when `logger` is set.

```typescript
import pino from "pino";

// pino accepts debug messages, but the SDK sends only errors
const client = new Anthropic({
  logger: pino({ level: "debug" }),
  logLevel: "error"
});
```